**Test Plan: Cases a Compliance API Window Poller Must Pass**

The component under test reads the Compliance API Activity Feed in time windows bounded by `created_at.gte` (lower) and `created_at.lt` (upper).

**Case 1: adjacent bounds.** Given a finished window with `created_at.gte=2026-04-20T07:00:00Z` and `created_at.lt=2026-04-20T08:00:00Z`, the base window computed next has `created_at.gte=2026-04-20T08:00:00Z`. Reusing the old `lt` as the new `gte` is what makes windows tile without gaps or overlap.

**Case 2: page size.** The poller never sends a `limit` greater than 5,000, the maximum for each page.

**Case 3: multi-page window.** Stub a response with `has_more: true`. The poller must send that response's `last_id` as `after_id` on its next request and continue until `has_more` is `false`. An implementation that retries with smaller time windows is an acceptable alternative.

**Case 4: late arrival.** Make an activity appear only after its window has closed. Tiling alone will miss it, since later windows start past its timestamp. The poller passes if it recovers the activity, either by widening each new window to overlap the previous one by a few minutes or through a periodic reconciliation pass over an older window.

**Case 5: repeats.** Deliver one activity in two overlapping windows. Deduplication on the activity `id` must leave a single stored record.

**Case 6: portability.** Feed the record-handling code a response fetched by cursor instead of by window. It should behave identically, because both consumption patterns return the same `Activity` objects under the same constraints and differ only in the state the client persists between calls.